How big is the rewrite? A furniture retailer's developer built an assembly-help assistant on Anthropic's Messages API, and management now wants Claude called through the company's Google Cloud account. She has to give an estimate by Friday.

Claude Models on Google Cloud (Google managed) is one of two Google Cloud offerings for Claude. Google operates it as part of Google Cloud's Agent Platform. Her estimate can be small for the request format, because requests are nearly identical to Messages API requests, with two main differences:

- **Where the model is named:** the endpoint URL carries it, so a cURL body drops `model`.
- **How the version is passed:** a cURL request puts `anthropic_version` in the body, not a header, set to `vertex-2023-10-16` or API version `2026-10-21`.

If she uses the Anthropic SDK, it handles both differences for her.